**Q: Getting "Claude in Academy is off for your organization." Fix?**

That message in Claude Academy means the organization you're signed in to has the Claude in Academy setting turned off. On Team and Enterprise plans, this setting controls whether users can use Claude while they learn. Ask an owner of your organization to turn it on, since Owners and Primary Owners are the ones who can change it.

Also check your sign-in. If you use Claude with more than one organization, confirm that you're signed in to the right one. While the setting is off, you can still take courses and earn completion badges.